Compliance settings limit where Claude Code supports MCP skills, the skills that MCP servers provide alongside their tools. Organizations with HIPAA enabled have no support for them. Organizations with zero data retention have no support for them in cloud sessions. In some other organizations, including those with customer-managed encryption keys, connector skills aren't supported in Desktop app or cloud sessions. On a cloud provider, the administrator decides instead.